Cumulative spend, when a `/claude-api hillclimb` eval run is tracked against a budget, is calculated from files on disk. The first part is `sum(cost_usd)` over every `vN/results.jsonl`, the per-case results of each round. The second part is the billed `usage` recorded on failed attempts in each variant's `errors.jsonl` sidecar, counted because failed spend is still spend. The total is never kept as a maintained counter.